No description, however well written, will make a prompt like "read file X" invoke a skill, says Anthropic's skill-creator skill in the claude-plugins-official repository on GitHub, describing Claude without naming a model version. A prompt that simple is therefore a poor way to test a description. The test set should instead hold tasks with enough substance that consulting a skill would really help Claude, and skill-creator applies this standard to the trigger eval queries written for description optimization.